**Finding the inbox socket path of a Claude Code session**

*Where's the socket path? Need it in a `SessionStart` hook.*

Read the `CLAUDE_CODE_MESSAGING_SOCKET` environment variable. Claude Code exports it to hooks and to Bash commands, and it holds the path of the session's inbox socket, the endpoint where cross-session messages from the same machine are delivered.

Timing is fine for your case as long as the session starts with messaging on. In such a session the variable is exported before any hook runs, and `SessionStart` is included.

To look the path up by hand, run `/status` and check the `Peer address` row. The path is displayed there with a `uds:` prefix.